`anthropic.Timeout` and `httpx2.Timeout` are the same class. The reason is that `anthropic`, the Python SDK for the Claude API, has been built on the `httpx2` HTTP library since version 1.0, and not on `httpx`. A call like the following therefore hands the client an `httpx2` timeout object, even though the code never imports that library:

```python
client = anthropic.Anthropic(
    timeout=anthropic.Timeout(60.0, read=5.0, write=10.0, connect=2.0),
)
```